One encryption key failure can hide itself from your webhooks. In a Claude API organization that uses organization webhooks (beta), the case arises when the failing key is the default workspace's encryption key and it encrypts the endpoint's signing secret, description or name. From then until the key works again, events of any type might be missed. That includes the notice about this very key, `external_key.failed`.